From inside a running Claude Code session, a developer can adjust how hard the model works and have the choice carry over to future sessions (max excepted, since it lasts one session when set interactively). While picking a model in `/model`, the left and right arrow keys move the effort slider. The dedicated route is `/effort`: alone it shows an interactive slider, with a level name such as `/effort low` it applies that level, and `/effort auto` returns to the model's default.